**Q: My requests set the `thinking` type to `"disabled"` on one route and `"between_tools"` on another. Anything to worry about if I change the Claude model ID mid-conversation?**

Yes. Before you switch, check which thinking types the new model accepts. A thinking type that the new model doesn't accept causes a 400 error, so don't assume `"disabled"` or `"between_tools"` carries over from the model you used before.

This differs from how old thinking blocks are handled. A thinking block that the new model can't use never causes an error: the API drops it for that request. The `thinking` setting gets no such treatment, so look it up for each model that your two routes can end up on.